Dolores runs operations for a twelve-person architecture studio on a Claude Team plan. A colleague mentioned that the admin area is being rearranged, so she blocked out Friday afternoon to screenshot every configuration, note who has which role, and rebuild her folder of browser bookmarks.

She can take the afternoon back. Organization settings in Claude is getting a new menu on Team and Enterprise plans, and the change is to how a person finds their way around. The studio's settings stay as they are, permissions stay as they are, and saved links don't change either. The bookmarks Dolores already keeps for admin pages need no editing, and she has nothing to re-enter or reassign. What she does need to learn is the layout, which groups pages into sections such as Spend and People.